Windsurf selected Claude for one ability in particular, according to Anthropic's case study on the AI coding company: understanding and reasoning about long sequences of development activity. The study, which names no specific Claude model version, says that Claude's extensive context window allows Cascade, Windsurf's coding agent, to stay aware of everything that has happened in a development session. Cascade uses that history to make better decisions about what to do next.